**Headers in the Windows Video SDK C++ quick start**

The C++ quick start in the Zoom plugin's `video-sdk/windows` skill opens with four includes and one macro. The first include is `windows.h`, and the other three are headers of the Zoom Video SDK for Windows: `zoom_video_sdk_api.h`, `zoom_video_sdk_interface.h` and `zoom_video_sdk_delegate_interface.h`. The macro `USING_ZOOM_VIDEO_SDK_NAMESPACE` follows on a line of its own, ahead of any SDK call.

```cpp
#include <windows.h>
#include "zoom_video_sdk_api.h"
#include "zoom_video_sdk_interface.h"
#include "zoom_video_sdk_delegate_interface.h"

USING_ZOOM_VIDEO_SDK_NAMESPACE
```